Deep in a coding session, a solo developer realizes that her settings screen needs a visual rethink. She doesn't want to leave her session, and she has had bad luck rebuilding interfaces from a pasted picture.

Claude Design, Anthropic's tool for visual work, works inside Claude Code, as Anthropic product designer Nate Parrott described on July 24, 2026. She can ask for a design from the session she already has open, on desktop or in the terminal. She can also use a command that creates, edits and syncs design projects:

```
/design
```

When the settings design is ready to become software, she hands it to Claude Code. Claude Code continues from the existing work instead of starting over from a screenshot.